**Q: Users message my Claude Managed Agents agent mid-task, and some calls need sign-off. Which setting keeps it responsive?**

Turn on async tools, which is the general recommendation. With them on, the agent carries on working and replies to messages while its tool calls are still running. Approvals become narrower in effect too: a pending approval holds only the call it belongs to. If one `always_ask` call is waiting for a person's review, the agent's other work continues and your users can still get answers.

The trade-off is that async tools can add cost. They can be turned off, so weigh that added cost against the responsiveness you need before settling on the setting.